A plugin hook that removes or writes files under a path on the user's device can hit different files after Claude Desktop copies it to an SSH host. The danger arises when the hook takes that path from a value that exists only on the device and isn't among those Claude Desktop sends, so it turns up empty. The underlying rule for SSH remote sessions is that copied hooks use the host's environment variables.